The wording of a Claude Code certificate error reflects the version that printed it. On releases earlier than v2.1.273, the `UNABLE_TO_GET_ISSUER_CERT_LOCALLY` and `SELF_SIGNED_CERT_IN_CHAIN` failures both ended with `Check your proxy or corporate SSL certificates`; no OpenSSL code was shown and `NODE_EXTRA_CA_CERTS` wasn't mentioned. The opening `Unable to connect to API: Self-signed certificate detected` is how Claude Code versions before v2.1.361 began the error for `SELF_SIGNED_CERT_IN_CHAIN`.